**Porting a browser driver to TypeScript**

Moving a custom driver for Claude's browser use tool into TypeScript brings two requirements. First, every member (browser action) has to be a method on the class rather than a field holding an arrow function, because the prototype is where the SDK looks. Second, one member changes its spelling. In the beta browser toolset of the TypeScript SDK, the `type` member is written with a trailing underscore, as `type_`.